**Q: When I fetch a chat's messages, do I also learn anything about the chat itself? And why did one come back with a blank title?**

You do. Alongside `chat_messages`, the Get chat messages endpoint of Anthropic's Compliance API (`GET /v1/compliance/apps/chats/{claude_chat_id}/messages`) returns chat-level metadata in the same response:

- `id` and `name` identify the chat.
- `created_at` and `updated_at` are its timestamps.
- `deleted_at` is the deletion timestamp, or null if the chat is not deleted.
- `href` is the URL to view the chat in claude.ai.
- `model` is the model selected for the chat.
- `organization_uuid` and `project_id` say where it belongs, and `project_id` can be null.
- `tags` holds the chat's own tags, and `user` identifies its creator.

For the blank title, check `deleted_at`. The `name` is empty whenever `deleted_at` is set.